A teaching assistant named Amara uses Claude Code on a shared lab computer to prepare programming exercises. When she finishes, another assistant takes the seat and needs to work under his own account, and Amara does not want to leave hers active.

Claude Code has a pair of built-in commands for this, both typed at the start of a message inside a session. Before she leaves, Amara signs out from her Anthropic account:

```
/logout
```

The next assistant signs in to his own Anthropic account with the opposite command:

```
/login
```

When Amara returns the next day, she runs `/login` to sign in again. Signing out is a different action from closing the program: `/exit` exits the Claude Code CLI, while `/logout` is the command that signs out from the Anthropic account.